Progress notes are short messages that some Claude models write between tool calls. On the Claude API, the `display` field of the thinking configuration can be set to stream them, and they suit an agent UI, where a user watches a model work through a series of tool calls. Because only some models write these notes, the option does not fill the gap everywhere. A developer should confirm that the chosen model produces them before designing the interface around them.